The sha recorded by `--approve-harness` in the Claude API skill's eval runner, `runner-scaffold.mjs`, has a narrow job: it detects changes in the files it digests. It should not be relied on as a security control. When the hillclimb loop (`/claude-api hillclimb`) later adds the runner command to an allowlist so that rounds can proceed unattended, the security boundary is that allowlist entry.